A job that marks new end customers as eligible for zero data retention (ZDR) with a list ID saved long ago can start failing on the Claude API. The update to the user profile, sent with the `platform-efs-attestation-2026-11-05` beta, comes back with status `400`. Swapping in a fresh ID is only half the repair: the customer is first matched against the newest list, and that list's `elst_` ID then goes in the mark. One cause of this error is a retired version of Anthropic's ZDR eligibility list.